**I keep seeing "Mollie MCP server" mentioned alongside Claude. I'm new to all this. What does it do for an AI agent?**

According to Mollie's listing in the Claude marketplace, the Mollie MCP server takes the Mollie API and turns it into a toolkit that AI agents can use, in the listing's word, "fluently." The areas it names for that work are payments, subscriptions and account data. In practice the toolkit is a list of named tools, each covering one action or lookup: CreatePayment for a payment, CreateSubscription for a subscription, and GetBalance or GetOrganizationDetails on the account side are among them.